**Highlighting on the `Every turn:` line**

`Every turn:` is one of two lines in the **Context cost** section that Claude Code's `/plugin` details pane shows for plugins in the official marketplace. It appears highlighted when the plugin's always-on figure is 2,000 tokens or more. The always-on figure is the number of tokens a plugin adds to every session where it is enabled, whether or not anything runs.